**What Claude takes over in a vendor comparison**

Claude removes four manual chores from comparing vendor proposals. It reads through the multiple PDFs, keeps track of pricing structures that differ from one vendor to the next, separates what is included in a price from what is sold as an add-on, and catches differences in contract terms that sit in the fine print. After reading all the uploaded proposals, Claude extracts the details needed for the decision and puts them in a comparison spreadsheet.